A payments developer on her first rotation does not trust a list of connected tools unless someone has tested them. She asks how she can tell which connections actually worked.

The fictional run1-webshop `STACK.md` in anthropics/oncall-kit records a probe result, meaning the outcome of a test against the connection, for each capability binding. For `metrics` the probe listed dashboards and read checkout.* series. For `logs` it ran a test query. For `code` it read CODEOWNERS and recent PRs. A success is marked ✅. A partial failure is marked ⚠️ and carried into the file's Gaps section, as in the pager row:

```markdown
| `pager` | the Opsgenie connection | ⚠️ read last 5 incidents OK; listing services 403'd | read-only key lacks service scope — gap below |
```

She checks the marks first, then reads Gaps for any ⚠️.